Tomás builds a voice assistant for a car rental desk. He began loading each caller's booking into the opening message to save a step, and now callers hear a longer pause before the first word. This technique is prefetch, and the Claude latency optimization cookbook (November 2, 2026) measured the same trade-off on the Claude API. Prefetch shortened p50 task time but delayed the first token in every model setting tested. The p90 time to first token rose from 0.65s to 0.92s on Opus 5.5 at low effort with fast mode, from 0.71s to 1.69s on Sonnet 5.5 at high effort, and from 0.82s to 3.39s on Haiku 5.5 at high effort. Prefetch therefore suits products measured on total task time, such as a chat agent. For Tomás's phone product, where the first response matters most, turning it off is the better fit.